**Q: Do the connect and setup tokens get pasted into `values.yaml` when I install a Claude Enterprise MCP tunnel with Helm? The field names made me think so.**

They don't. The file contains no token. `connectTokenSecret` and `setupTokenSecret` hold the names of Kubernetes Secrets that you create separately. Beyond those names, the file carries the tunnel ID, the tunnel domain, and your routes:

```yaml
tunnel:
  id: tnl_01...
  domain: abc123.tunnel.anthropic.com
  connectTokenSecret: tunnel-connect
certificates:
  setupTokenSecret: tunnel-setup
gateway:
  config:
    routes:
      docs: http://docs-mcp.example.corp:8080
      search: http://10.0.12.7:9000
```

Replace the sample ID, domain, and routes with your own. If an existing install is staying in place, create this file in a new directory so that the older install keeps its own files.